**Q: Drop shadow and gradient background on message bubbles in a Claude Code mod: what's the syntax?**

Both are box properties in the `style` object that the mod passes to `$.theme.set`, and both are written as objects. `shadow` has `x`, `y`, `blur`, and `color`. `fill` draws a gradient or a vector drawing behind the text. This style applies both to blocks of text in Claude's replies:

```javascript
const style = {
  AssistantMessage: {
    shadow: { x: 0, y: 2, blur: 8, color: 'rgba(0, 0, 0, 0.15)' },
    fill: { gradient: { stops: ['#dbe8ff', '#c4d6f5'] } },
  },
}
```

`UserMessage` and `ToolUse` accept them too, while `Text` and `Heading` take text properties only. The result shows in the Desktop app's Code tab with Claude Code v2.1.329 or later, and `ThemeStyle` in your build's types gives each value's format and range.